**Q: I want a log line for every attempt the Claude SDK makes when it falls back after a refusal, including the retries. I was going to add my logging middleware in any old position. Does order matter?**

It does: register your logger after the fallback middleware. Client-side fallback is the beta SDK middleware on Claude Platform that retries a refused request on the models you list. An SDK middleware that is registered after it sees every request, which covers the original attempt and each retry.

When you set up the client, add the fallback middleware first and your logging middleware second. You can then compare the log with the response's `model` field and `fallback` blocks, which show the models that ran.